**Telling a new session what to do, then watching it**

After creating a Claude Managed Agents (beta) session, you give the agent its instructions as a message and observe progress live on the session event stream. The instructions travel as a text block inside an event of type `user.message`. In the Python SDK, given an `anthropic.Anthropic()` client and the created `session`, the method that sends this event is `client.beta.sessions.events.send`:

```python
client.beta.sessions.events.send(
    session.id,
    events=[{
        "type": "user.message",
        "content": [{"type": "text", "text": "Write today's date to date.txt."}],
    }],
)
```